The ClickHouse connector for Claude lets a user inspect ClickPipe configurations through natural conversation. It is listed in the Claude marketplace as a way of connecting Claude to ClickHouse Cloud databases, and ClickPipe inspection sits beside its querying, browsing, backup monitoring and billing review features. Two of its tools carry the ClickPipe name:

```
list_clickpipes
get_clickpipe
```